The `k12-lesson-differentiation` skill in anthropics/k12-teacher-skills gives Claude two paths for grounding a science lesson in standards, following Step 2, "Ground in standards", in SKILL.md. If the Learning Commons Knowledge Graph is connected, Claude uses the Science section of `references/learning-commons-kg.md`, and it passes the relevant jurisdiction in the Knowledge Graph call when the state is known from Step 0. If the Knowledge Graph is not connected, Claude proceeds from best knowledge and adds the disclaimer footer to the teacher plan.